**Where an Owner adds an Azure key for Claude Enterprise**

An Owner or Primary Owner making the irreversible move to a customer-managed encryption key (CMEK) on Claude Enterprise works in claude.ai. The clicks run **Add key**, then **Continue**, then **Add**. Before **Continue** come a **Display name**, the **Azure Key Vault** option and a checkbox confirming the CMEK documentation was read; before **Add** come the key details. All of it starts from **Encryption keys** on the **Data and privacy** page, under **Organization settings**.